The `tunnel-domain` key of the `mcp-tunnel` Secret holds the tunnel's domain after the Anthropic Helm chart for MCP tunnels (research preview on Claude Platform, chart version 2.1.0) has created the tunnel through programmatic access. This command reads and base64-decodes it:

```bash
kubectl -n mcp-tunnel get secret mcp-tunnel \
  -o jsonpath='{.data.tunnel-domain}' | base64 -d
```

The Claude Console shows the same domain on the tunnel's detail page, opened from the MCP tunnels page, with the workspace that holds the tunnel selected in the sidebar's workspace picker.